It is early on a production day, and an operations analyst needs the plant's numbers, but the tools that refresh the online page are missing from his session. The Claude for Manufacturing plugin covers this with a rule called "Fall back, never stall." If the artifact publish tools are not available in the session, or a call fails, the run still completes the old way. He gets the page in the conversation, its placement line, and one plain sentence saying the dashboard was not updated. The skill is to give the reason in a few words: tools not available, the publish was refused, or the record write failed. The example in `live-dashboard.md` reads:

> *The dashboard was not updated: the artifact tools are not available in this session. Here is today's page; save it over yesterday's.*